"Keep it to one line, she's mid-sprint," is a note that a running-coach app wants applied to the current reply only. The developer adds it, then deletes it from the history by hand before the next exchange. Claude Platform has turn-scoped system messages for this: system messages that use `clear_at` so that they are scoped to a turn.

They are in beta on the Claude API, Claude Platform on AWS, Amazon Bedrock, Vertex AI and Microsoft Foundry, and requests need `mid-conversation-system-clear-at-2026-08-21`. On Bedrock and Vertex AI, pass that value as a beta.

Model support mirrors mid-conversation system messages: Claude Opus 5, Opus 5.6, Opus 5.5, Opus 4.8, Fable 5, Fable 5.1, Fable 5.2, Mythos 5, Mythos 5.1, Mythos 5.2, Sonnet 5.6, Sonnet 5.5 and Haiku 5.5. If the coaching app runs on Claude Sonnet 5, it must change models first.